**Step 10, Emit, and the figures block**

Step 10 (Emit) of the `daily-production-report` skill in Claude for Manufacturing tells Claude: "Build the figures block first, in code, then write from it." Each count, total, percentage and "N of M" is printed from a computation run in the session and listed in the block with its filter, per `../../shared/computed-figures.md`. Prose and tables quote the block, and nothing is retyped from memory. Required on every run, attended or not, the block forms part of the structured data behind the report, which lets every number be checked rather than taken on trust.